**`C:\Program Files\ClaudeCode` and managed settings on Windows**

`C:\Program Files\ClaudeCode` became the preferred location for Claude Code's managed settings on Windows in version 2.0.58. The preference is conditional: it applies if that directory exists. The 2.0.58 release notes also warned about the other location, `C:\ProgramData\ClaudeCode`, stating that support for it would be removed in a future version of Claude Code.